**Checklist: giving each agent in a multiagent session the right tools**

In Claude Managed Agents (beta), every agent in a multiagent session runs with the tools from its own configuration. Go through these items for each `client.beta.agents.create` call in the Python SDK. They all concern the `agent_toolset_20260401` toolset, where `default_config` sets the baseline and `configs` adjusts individual tools by name.

1. **Narrow agents start from off.** To grant only a chosen set of tools, disable the baseline and enable each wanted tool separately.

```python
tools=[{
    "type": "agent_toolset_20260401",
    "default_config": {"enabled": False, "permission_policy": {"type": "auto"}},
    "configs": [{"name": n, "enabled": True}
                for n in ("read", "glob", "grep", "web_fetch", "web_search")],
}]
```

2. **A researcher gets five tools.** The list above makes a read-only research worker. It covers files through `read`, `glob` and `grep`, and the web through `web_fetch` and `web_search`. Every other tool remains disabled through `default_config`.

3. **A research lead can reach the web itself.** The lead is the agent that delegates, and it keeps verification and the final synthesis. It therefore enables both web tools to check the sources its workers cite.

```python
tools=[{"type": "agent_toolset_20260401",
        "default_config": {"permission_policy": {"type": "auto"}},
        "configs": [{"name": n, "enabled": True} for n in ("web_fetch", "web_search")]}]
```

4. **Copies are used sparingly.** A `{"type": "self"}` spawn has the lead's model, prompt and tools, without further delegation. The lead's prompt reserves it for a sub-analysis that needs full capability.

5. **Different skills mean different agents.** Each specialist has its own model, a narrow `system` prompt and only the tools its job requires. A concurrency reviewer on `claude-sonnet-5-6`, for example, enables just `read`, `glob` and `grep`. Specialists are listed by ID next to `{"type": "self"}` in the lead's `subagents.predefined_agents` roster.